**My Python script needs to send prompts to Claude. What kind of credential does it log in with, and how does it find it?**

One option is a Developer API key, a secret that lets your code call Claude. You create it in the Claude Console and put it in the `ANTHROPIC_API_KEY` environment variable:

```bash
export ANTHROPIC_API_KEY="sk-ant-..."
```

Both the Claude SDK and the CLI read that variable automatically. The `export` line above lasts for the current shell session.

Claude Platform has a second kind of key with a similar name, the Admin API key. Its job is managing an organization, while the Developer API key is the one that calls Claude, so your script wants the Developer kind.